**Artifact database read no longer asks for folder approval. Bug?**

*Claude Code used to pause for working-folder approval when it read an artifact's database and saved the result to the scratchpad. Now it goes straight through.*

That is a deliberate change. In Claude Code 2.1.269, released on September 11, 2026, artifact database reads that save into the session scratchpad were changed so that they no longer stop for working-folder approval. The scope is specific: the change covered reads of an artifact database whose output is saved into the session scratchpad, which is the case you describe. Running `claude --version` will tell you whether your installation is at 2.1.269 or later.